Two symptoms in an agent built on Claude Sonnet 5.5 can trace back to a reduced effort setting. The first is a change left unverified, which can happen at `low` effort, where thinking stays short. The second is a long agentic task interrupted by a check-in with the user before completion, which is more likely at `low` and `medium`. Effort is the main control over how much this model thinks, and lowering it alters the way the model completes such work.